The EFS terms are part of the first step in moving a customer to Enterprise Frontier Safeguards (EFS) on Claude Platform when that customer was marked under only the zero data retention (ZDR) terms. The platform finishes setting up its organization, those terms included. It then asks its Anthropic account team to confirm that it can mark this particular customer for EFS. Nothing further should happen until the answer arrives, since the steps that follow end the customer's ZDR.